One workspace is as far as an ordinary `ant` CLI sign-in to the Claude Console reaches. Changing things throughout the organization calls for an admin sign-in, meaning one that carries the `org:admin` scope. A person with the admin role can request that scope on top of the ones normally requested, without replacing them, by passing `--admin` to the login command, as in `ant auth login --profile admin --admin`.